A developer at a bicycle parts distributor already sends PDF manuals to Claude with Amazon Bedrock from Python. His prompts end with "please tell me where you read this," and he wonders how much code he must rewrite to get source locations as structured data.

The citations feature needs only one extra parameter. In the `document` dictionary, the part of the user message that describes the PDF, he adds `"citations": {"enabled": True}`:

```python
{
    "document": {
        "format": "pdf",
        "name": "manual",
        "source": {"bytes": file_bytes},
        "citations": {"enabled": True}
    }
}
```

Here `file_bytes` holds the raw bytes read from the PDF. The setting tells Claude to track where it finds information and to include citation data in its response. He should expect the response shape to change: it will contain citations content parts alongside the regular text parts.